**Q: Can I sign in to Claude Code, or check whether I'm signed in, straight from my shell?**

Yes. Claude Code 2.1.41 (February 13, 2026) added three CLI subcommands under `claude auth`:

```bash
claude auth login
claude auth status
claude auth logout
```

Use `claude auth login` to sign in, `claude auth status` to check your authentication state, and `claude auth logout` to sign out. They are subcommands of the `claude` executable, so you type them at the shell prompt rather than as slash commands inside a conversation. All three arrived together in 2.1.41, so if your shell rejects them, run `claude --version` and confirm that you have that release or a later one.